**Q: I assumed any Anthropic API key from our company could update the Claude Code managed settings configuration. Is that not the case?**

No, the endpoint is specific about credentials. `POST /v1/organizations/claude_code/managed_settings/configuration` accepts an organization-level Admin API key that carries the `write:claude_code_managed_settings` scope. Both conditions apply: the key must be an Admin API key at the organization level, and it must have that scope. Pass it as a bearer token:

```bash
curl https://api.anthropic.com/v1/organizations/claude_code/managed_settings/configuration \
    -H 'Content-Type: application/json' \
    -H 'anthropic-version: 2026-10-21' \
    -H 'anthropic-beta: ce-claude-code-managed-settings-2026-10-06' \
    -H "Authorization: Bearer $ANTHROPIC_API_KEY" \
    -d '{}'
```

The right key isn't enough by itself. The Claude Code Managed Settings API is a beta for Claude Enterprise organizations only, and a request without the beta header shown above returns `404`.